# Troubleshooting Claude Code attribution settings

## A whole settings file stopped applying after an attribution change

**Symptom.** Someone added the following to the shared `.claude/settings.json`, and for some teammates none of the file's other keys apply any longer.

```json
{
  "attribution": false
}
```

**Cause.** Setting `attribution` to `false` switches off the commit trailer, the pull request text and the session link that Claude Code adds, but only v2.1.281 and later accept that value. Older versions reject it and skip the entire user, project or local settings file containing it.

**Fix.** In any file that versions before v2.1.281 also read, use the object form, with empty strings for `commit` and `pr` and `false` for `sessionUrl`:

```json
{
  "attribution": {
    "commit": "",
    "pr": "",
    "sessionUrl": false
  }
}
```

## Pull request text came back after customizing commits

**Symptom.** A file had `includeCoAuthoredBy: false`, which omitted both the commit trailer and the pull request text. After `attribution.commit` was added, pull request descriptions carry attribution again.

**Cause.** As soon as `attribution.commit` or `attribution.pr` is set, Claude Code ignores the deprecated `includeCoAuthoredBy` key. Whichever of the two you left unset falls back to its default text.

**Fix.** Set `attribution.pr` to `""` explicitly.

## Commits don't match the configured `commit` line

**Cause to check.** Look for an attribution rule in CLAUDE.md or memory. Claude Code tells Claude that such instructions of yours take precedence over the `commit` and `pr` lines, unless the line comes from managed settings deployed by your organization.